Does a message thread (beta) on the Claude Messages API remember which container an earlier turn used? It does not, since the container `id` is never stored with the thread. A continue request, which otherwise carries only the new messages, still has to identify the container whenever it uses one, and it has to list the same `skills` as every other request in the thread. Both pieces travel in the `container` request field.